**Resumable Messages: the case it covers in thinking troubleshooting**

Resumable Messages is the Claude API feature for one specific outcome: thinking consumed the entire `max_tokens` limit. Thinking and answer text count against that single limit, so a request can run out while Claude is still reasoning. With Resumable Messages, Claude continues that same reasoning in another request. It sits beside two other fixes for a `max_tokens` stop, which are raising the limit and lowering effort.